If someone at a customer's company can't approve a product's OAuth app on `auth.claude.com`, their role is worth checking. For Linked billing, the Claude Platform OAuth (beta) feature where a customer's Claude organization pays for the product's Claude usage, approval is limited by role in that customer's organization. Only users with the Admin role or the Billing role there can give it.